Helen manages the front office of a veterinary clinic, and her Gmail inbox is cluttered with junk offers, outdated notices, and an appointment request that ended up marked as junk by mistake. She wants to know whether Claude can help with this kind of cleanup.

The Gmail connector for Claude has three groups of tools for it. Its filter tools are `create_filter` and `list_filters`. Its spam tools are `mark_message_spam`, `mark_thread_spam` and `unmark_message_spam`, the last being the one that matches Helen's misfiled appointment request. Its trash tools are `trash_message` and `trash_thread`. Marking as spam and trashing each come in two versions, one acting on a single message and one on a thread, which is a whole conversation. All seven appear in the tool list on the connector's Claude marketplace page.